How much should the model think? Claude Haiku 4.5 code could answer with a number of tokens:

```json
"thinking": { "type": "enabled", "budget_tokens": 8000 }
```

Claude Haiku 5.5 refuses that value with a 400 error, whatever the number. Its Messages API requests answer the question with an effort level, and either drop `thinking` or set its type to `adaptive`:

```json
"thinking": { "type": "adaptive" },
"output_config": { "effort": "medium" }
```

This mode is called adaptive thinking, and its control is `output_config.effort`.